A Claude Enterprise survey is a short questionnaire that admins send to users inside Claude. In Claude Cowork it appears as a card between tasks, and in chat it appears after a reply. It never interrupts a running task, and each user sees it only once. The admin decides whether it goes to all members or to specific groups, picks Cowork, chat or both, and sets the start and end dates.